**Q: I honestly don't remember everything I answered during setup. When I run the customize command in the corporate-legal plugin, will it show me what I have now?**

It is written to do that. The `/corporate-legal:customize` skill, from Anthropic's anthropics/claude-for-legal repository, has Claude list the contents of your practice profile as a grouped map, with a one-line summary of each current value. The groups are:

- Company / who you are
- Active modules
- Risk posture
- People
- M&A module
- Board & Secretary module
- Public Company module
- Entity Management module
- Workflow
- Integrations

After showing this map, the skill has Claude ask what you would like to adjust. You can pick one of these groups or describe the change in your own words.